# Code review: a "read-only" audit agent in TypeScript

**Change under review.** A teammate wrote an agent with the TypeScript Claude Agent SDK that is meant to analyze code and leave every file untouched. The code was adapted from a Python script:

```typescript
import { query } from "@anthropic-ai/claude-agent-sdk";

for await (const message of query({
  prompt: "Review utils.py for bugs that would cause crashes.",
  options: {
    allowed_tools: ["Read", "Glob", "Grep"],
    permission_mode: "acceptEdits"
  }
})) {
  if (message.type === "result") console.log(`Done: ${message.subtype}`);
}
```

**Comment 1: option names.** `allowed_tools` and `permission_mode` are the Python spellings. TypeScript writes option names in camelCase: `allowedTools`, `permissionMode`, and `systemPrompt` for Python's `system_prompt`.

**Comment 2: renaming the field isn't enough.** The three tools are well chosen, since `Read`, `Glob` and `Grep` are the set for read-only analysis. They are in the wrong option, though. `allowedTools` pre-approves what it lists and doesn't remove anything else. The agent can still call other tools, subject to the permission mode, and `acceptEdits` is the mode that auto-approves file edits. The option that limits the built-in tools to a set is `tools`.

**Comment 3: read permissions as a whole.** The permission mode, which sets the level of human oversight, isn't judged alone. The SDK evaluates the active mode together with your allow and deny rules in a fixed order, so the mode and the rules belong in the same review.

**Requested change.** Pass the set as `tools`, and drop `acceptEdits`, which an agent that makes no edits has no use for:

```typescript
options: {
  tools: ["Read", "Glob", "Grep"]
}
```